**The `stop_sequences` parameter**

`stop_sequences` is a request parameter that takes a list of strings. As soon as Claude generates any string on that list, it stops immediately and returns whatever it has generated up to that point. The Claude Academy course on Claude with Google Cloud's Vertex AI passes it in Python through its `chat` helper, which forwards the list to `client.messages.create`:

```python
answer = chat(messages, stop_sequences=["5"])
```